A recruiter at a three-person staffing agency finishes a scheduled phone conversation with a hiring manager. She would like it recorded in HubSpot without typing in the title, the start time and the length herself.

This is the call path of the `crm-autopilot` skill in Anthropic's Small Business plugin. The skill logs a HubSpot Call engagement, the activity type `CALL`, and its reference file `hubspot-fields.md` says where each value comes from:

- `hs_call_title` is the event title.
- `hs_call_body` is a summary.
- `hs_call_duration` comes from the calendar.
- `hs_timestamp` is the event start.

The skill associates the engagement with the contact or contacts and with the deal. One detail matters for the recruiter: the duration is taken from the calendar, so the logged length reflects the calendar entry. The activity is dated at the moment the event began.